Monday brings a surprise for a florist's delivery-planning tool. Its scheduled Claude Managed Agents job failed on Saturday, the server paused it, and now the developer's corrected file is refused although `ant --version` shows an up-to-date CLI.

From version 2.18.0, `ant apply`, which syncs resource files to Claude Platform, refuses any deployment that was paused or unpaused since its last apply. A pause that the server made after a failed run counts as well. Getting past the refusal takes `--force`:

```sh
ant apply --force deployments/delivery-plan.md
```

The flag calls for a check every time it is used: the developer first confirms that nobody made other changes to the resources. A coding agent doing this work for her has her make that check and adds `--force` only once she says to go ahead, never on its own.